A graduate student notices that Claude removed old simulation outputs with a `find -delete` command and no confirmation appeared, though `rm -rf` always brings one up. He asks whether his safety add-on is broken.

This is a documented limit of Blast Radius, the Claude Code mod that holds risky shell commands. It reads the command text and doesn't parse shell fully. It therefore doesn't catch `$(...)`, aliases, `eval`, `bash -c "..."`, `xargs rm`, `find -delete`, or scripts that call `rm`. Wrappers slip past as well, such as `timeout 5 rm`, `doas rm`, `time -p rm` or `env -i rm`.

The mod errs in the other direction too: it holds a few harmless commands, such as a commit whose message contains `; rm -rf`. For a hard block on a command, the README points to permission rules.